**My code loops over the `content` of a web search result block as if it's always a list, and sometimes it breaks. What am I missing?**

The `content` of a `web_search_tool_result` block in the Claude Messages API takes one of two shapes. It is either an array of `web_search_result` items or a single `web_search_tool_result_error` object with an `error_code`, so check the shape before iterating. Each result item has `encrypted_content`, `title` and `url`, plus an optional `page_age`. The block also has a `tool_use_id` that begins with `srvtoolu_`. The error form looks like this:

```json
{
  "type": "web_search_tool_result",
  "tool_use_id": "srvtoolu_abc123",
  "content": {"type": "web_search_tool_result_error", "error_code": "unavailable"}
}
```